**Multiagent orchestration: a self-hosting difference**

Multiagent orchestration is the Claude Managed Agents feature with which an agent hands work to other agents. A self-hosted Claude Managed Agents server adds a condition to what the hosted guide describes: the server's settings are able to restrict dynamic workflows or switch them off. An example from the hosted guide that relies on dynamic workflows is therefore subject to how the particular server is configured.